Omar gets a desktop ping from Claude Code when he works in it interactively. The same setup stays silent in his nightly `claude -p` run, and it went silent interactively too after he made the script run in the background.

The ping comes from a hook that returns `terminalSequence`, a JSON field holding an escape sequence. Claude Code writes the sequence itself when it processes the hook's output, so the field works even on events that discard `systemMessage` and `continue`, such as `Notification` and `StopFailure`.

Two limits explain Omar's silences. Claude Code writes the sequence only in an interactive session, and only while its interface is open; in non-interactive mode with the `-p` flag and in the Agent SDK it ignores the field. The field also works only from a hook that doesn't run in the background. Turning `async` and `asyncRewake` off restores the interactive ping.